**Customer gives no budget and no headcount. What does the commerce-agents `planning-goals` skill have Claude do?**

Claude builds on a stated assumption for each missing fact. The skill, part of the shopping agent in Anthropic's anthropics/commerce-agents repository, names five facts that shape a plan: the goal, who it involves, where it happens, when it must be ready, and the budget. Claude is told to take whichever of these the request and the customer profile supply. For each one still missing, it works from a round-number assumption and states it openly, for example "sized for two" or "no budget given, so mid-range picks". Stating the assumption lets the customer correct it in a word.